To reopen a hackathon demo to visitors, a student-club developer tries to clear all address restrictions by submitting an empty list. From the lab it is rejected one way, and from a phone hotspot another.

Both refusals come from the IP allowlist being on. The Admin API for it (beta, header `admin-ip-allowlist-2026-10-22`) returns 400 `ip_allowlist_cannot_remove_last_range` when the new list is empty. The choices are to keep a range or to turn the allowlist off in settings first. The API can't turn it off, so someone who manages the allowlist, such as an admin or owner, does that.

The hotspot attempt got 403 `ip_not_in_allowed_range`, which means the sender's address isn't on the list. The request has to come from a listed address. If the range covering that address was only just added, trying again later is the fix.